**Q: I'd like to measure how people use form help. Which analytics events does the Zoom plugin's Form Completion Assistant example record?**

Four events, all sent through `trackEvent`, a function defined by your app. In the quick start of this guide, from the partner-built Zoom plugin in Anthropic's knowledge-work-plugins repository, `form_help_requested` fires when the customer clicks the help button and includes the form type and step. The Zoom Cobrowse SDK events for an agent joining and leaving trigger `form_assistance_started` and `form_assistance_ended`. On submit, `form_completed` carries a `hadAssistance` flag and the step count, where `sessionRef` is the stored session object:

```javascript
trackEvent("form_help_requested", {
  formType: "loan_application",
  step: currentStep
});

trackEvent("form_completed", {
  hadAssistance: sessionRef !== null,
  steps: currentStep
});
```